A CTO weighing which format to adopt for agent instructions asks whether it matters that anyone outside the originating company can propose changes.

Andrew Qu, Chief of Software at Vercel, thinks it does. He built the skills.sh registry on Anthropic's open Skills spec, and he likes that the standard is open, that anyone can contribute and that the best ideas win. He argues that when people can submit ideas, rather than everything being closed to a single-threaded roadmap, new and more ergonomic ways of doing things appear. His example is URL-based discovery: someone at Cloudflare published a spec for finding skills at something like a `/.well-known/skills` path on a domain, and Qu implemented it in his `npx skills` installer. Had that person been unable to share the idea, and had Qu not seen it, he says that pattern would never have existed.